An IT director notices that his teams send quick lookups and heavy analysis to AI alike, and he has little view of how much is being used. He wants each job handled by a suitable model without overspending, and he wants to see the usage.

Glean's Claude Marketplace listing names two components for this, under the heading "Get the right model for each task." Glean Model Hub provides access to Claude models. Glean Intelligence matches tasks to models based on performance and cost, and it gives teams visibility into AI usage. The roles are separate: Model Hub is how the Claude models are reached, while Glean Intelligence handles the matching and the usage view. His concerns about fit, spending and oversight fall to Glean Intelligence.